Late in a maintenance window, Aisha's script for changing her company's Claude Code settings mode logs a `503`. She is the on-call engineer at a streaming service, and she cannot tell whether the change went through or whether running the script again could do harm.

For the Claude API endpoint Update Claude Code Managed Settings Configuration (`POST /v1/organizations/claude_code/managed_settings/configuration`), a write that returns `503` may have applied. So the error is not proof that nothing changed. Retrying the write is safe, and Aisha can send the same request again rather than building logic to undo it.

The endpoint belongs to the Claude Code Managed Settings API, which is in beta for Claude Enterprise organizations only. Her retry keeps the header `anthropic-beta: ce-claude-code-managed-settings-2026-10-06` and the organization-level Admin API key with the `write:claude_code_managed_settings` scope.